**Glossary: Compliance API Terms and the Rule Attached to Each**

**Claude Code cloud session.** A Claude Code session that runs on cloud infrastructure instead of the user's machine. Runs of Claude Code cloud scheduled tasks fall in this group. The Compliance API does not capture these sessions, except those belonging to a project in the new projects experience, for which coverage is in beta.

**Customer-managed encryption key.** Organizations using one receive transcripts of local sessions (sessions on users' machines) as usual. During any period when the key cannot be used, session metadata remains listed and the messages endpoint answers with 503 Service Unavailable.

**Flagged message.** A message that the Safety Cases API returns. For Claude Console workloads and Claude API workloads authenticated with an API key, it is the only message content that the Compliance API exposes. The Activity Feed is no alternative source, because it holds resource events without prompt or response text.

**Parent organization.** The Claude Enterprise organization above a customer's linked claude.ai and Claude Console organizations, of which there can be many, such as one for staging and another for production. Identity, SSO, and SCIM are shared across them. Billing, members, projects, and API keys belong to each organization individually. A single key can list the linked organizations through the Compliance API.

**Merge organizations.** The area of the Organization and access page in claude.ai where organizations are linked under a shared parent. It is shown only to an organization with a parent organization and a verified domain, which comes from the **Verify your domain(s)** step of single sign-on (SSO) setup. It is hidden for a hybrid deployment and when the parent is enrolled in Centralized Management.